At least three runs (n>=3) around the selected effort point are called for before a cheaper Claude configuration is treated as confirmed, and they go on held-out cases whenever the eval has some. Timing matters too: prompt tuning must be complete, and any cheaper model-and-effort cell that won promotion in the Step 4 re-probe must already be in place. In an eval-driven cost-reduction search, this closing measurement is the final effort re-sample, Step 5, which also serves as the registered joint confirm.